An outcome in Claude Managed Agents (beta) is a statement of what "done" looks like for a session, and defining one changes the session from conversation into work. Once an outcome is set, the harness that runs the agent drives an iterate -> grade -> revise loop. The loop stops when the artifact meets the rubric (your written criteria), when it hits the `max_iterations` limit, or when it is interrupted.